Every month the controller at a manufacturing company asks the IT director for Claude billing details, and every month he signs in and forwards screenshots. He doesn't want to make her an Owner just for that.

Admin permissions on custom roles, available on Claude Enterprise plans, fit this case. They delegate access to admin settings such as billing, user management or privacy without granting the Owner role. A role with admin permissions needs no user capabilities, so a "Finance" role can grant Billing access with no chat or Claude Code at all.

He goes to Organization settings > Roles, clicks "Add role," opens the Permissions tab and sets the Billing area to "Can view" or "Can manage." Configuring admin permissions is optional. Roles left unconfigured grant no admin access, and administration stays with Owners and Primary Owners.